The spring hackathon is over, and organizer Priya is left with a dozen team workspaces in her university lab's Anthropic organization. She writes a Go cleanup script, types `client.Beta.Organization.Workspaces.Delete`, and the compiler reports that no such method exists.

In the Anthropic Go SDK, the beta `client.Beta.Organization.Workspaces` service has no `Delete` method. It has `Archive`, and that is the call her script should make for each finished team. `Archive` takes a context, the workspace ID and an `anthropic.BetaOrganizationWorkspaceArchiveParams` value. The request is POST /v1/organizations/workspaces/{workspace_id}/archive, not an HTTP DELETE, and the return value is the workspace type `*anthropic.BetaWorkspace`.

```go
// body is an anthropic.BetaOrganizationWorkspaceArchiveParams
archived, err := client.Beta.Organization.Workspaces.Archive(ctx, workspaceID, body)
```